**Q: I'm new to plant data. If every system tracks the same part, why can't the Claude for Manufacturing plugin just match on the part number as written?**

Each system writes it differently. The join-keys reference of the plugin's `data-consolidate` skill shows one example part in four places:

- ERP (enterprise resource planning) item master: `PN-4471-B`
- MES (manufacturing execution system) production export: `4471B`
- Quality inspection export: `4471-B Rev 2`
- Maintenance spares list: `Bracket, Upper, 4471`

All four refer to the same part. Only the first three are joinable, since the spares list uses a descriptive name, and none of them match as-is. A plain text comparison would link nothing here, so the identifiers need normalizing before a join.